Signing a multi-year enterprise contract requires a startup to show the support posture of a far larger organization, according to Anthropic's Founder's Playbook, and it argues a small team can get there by combining Claude, Claude Code and Claude Cowork. Part of that posture is day-to-day operations: routing tickets, running escalation workflows, updating documentation when the product changes, tracking renewals and keeping up customer success reporting. The playbook assigns this operational layer of enterprise support to Claude Cowork.